**Blocked even though the project notes permit it**

You may have written in `CLAUDE.md` that deploying to staging is allowed, or auto memory may already say so, and Claude Code auto mode can still block the deploy with a policy denial. The classifier behind auto mode might not treat either file as approval from you. To record the permission where the classifier reads it, describe the action in an `autoMode.allow` entry and keep `"$defaults"` in that list to retain the built-in rules.